**Q: I saw something called Linkly in the Claude marketplace. What is it?**

Linkly is a platform for link management and analytics. The Claude marketplace lists it as a connector, which is an integration that gives Claude tools for working with an outside service. The listing summarizes the connector in one line: "Create and manage short links, track click analytics, and automate URL management." That line names three areas of use, which are making and maintaining short links, following the clicks that those links receive, and automating the management of URLs. The Linkly listing has an "Add to Claude" button for connecting the service.